**Q: Am I right that Reddit Ads Optimizer – Automations.app can check my paid ad copy against policy?**

Yes. The plugin, which is listed in the Claude marketplace, includes a skill named reddit-ads-ads-policy for that purpose. It reviews Reddit paid ads against official policy, and the review is wider than the wording alone. Four things are covered: the ad copy, the claims that the ad makes, the audience context, and the disclosures. Like the other skills in Reddit Ads Optimizer – Automations.app, reddit-ads-ads-policy is read-only, so what you get is a review, and any edits to the ad remain yours to make.